A security lead at a small firmware shop keeps risk notes as loose paragraphs in a wiki, and reviewers can't tell which line of C each note refers to. The vulnerability detection agent recipe in the Claude Cookbook (published April 22, 2026) gives those notes a fixed shape. The recipe is written in Python on the Claude Agent SDK and uses `claude-opus-4-7`. Its bootstrap step drafts a threat model from code alone, and part 4 of the schema in the prompt is a table:

```
## 4. Threats
| id | threat | surface | asset | impact | likelihood |
```

In the recipe's sample run against `canary.c`, a small C file with planted bugs, the agent filled this table with seven threats, T1 through T7. Code-level bugs came with file and line ranges such as `canary.c:8-9`. Pointing the agent at a real target requires authorization to assess that code.